**Q: I can't add a second stage, and I do want style complaints gone. Will "report important bugs" give Claude Sonnet 5 enough to go on?**

Avoid it. "Important" is a qualitative term, and when Claude Sonnet 5 has to find and filter code-review issues in a single pass, the advice is to make the reporting threshold concrete. Describe which consequences qualify and which items may be skipped, for example:

```text
report any bugs that could cause incorrect behavior, a test failure, or a misleading result; only omit nits like pure style or naming preferences.
```

This removes the style and naming complaints you dislike while keeping real bugs in the report. The precise wording matters since Claude Sonnet 5 might leave out findings it judges to be below whatever bar you state.